Ines maintains the PHP back end of a property management company. Her team wants to hand longer agent jobs to Anthropic's managed service, but the Anthropic PHP SDK (anthropic-sdk-php) in the project is pinned to 0.11.0 and offers nothing for it. She has begun writing the HTTP calls by hand.

The product she wants is Claude Managed Agents, and an upgrade replaces her workaround. Version 0.12.0 of the PHP SDK, released on 2026-04-08, added support for Claude Managed Agents, so 0.12.0 is the lowest version she can pin. Later releases widened that support: 0.17.0 (2026-04-23) brought Managed Agents Memory in public beta, and 0.20.0 (2026-05-06) added multiagents, outcomes, webhooks and vault validation. If her plans include those parts, she needs the matching later version.